# How Claude Code runs inside a development container

A development container, usually shortened to dev container, is a definition of one isolated environment that every engineer on a team can run in identical form. Installing Claude Code in it moves command execution off the host machine: whatever Claude runs, it runs in the container. File edits still reach the developer, because changes to project files show up in the local repository while the work is going on.

The container itself is a Docker container. It can live on the developer's own machine or on a cloud host such as GitHub Codespaces. An editor that supports the Dev Containers spec attaches to it; VS Code, GitHub Codespaces, JetBrains IDEs and Cursor are examples. Plain Vim, like any editor lacking dev container support, falls outside this workflow.

Responsibilities divide between the two sides as follows:

| Side | What happens there |
|---|---|
| Editor | Browsing and editing files in the usual way |
| Container | The integrated terminal, language servers, build tools and Claude Code |

The link between them is a bind mount: the repository on the host is mounted into the container and serves as the workspace. Since Claude Code sits on the container side, its view of files, dependencies and tools matches what the rest of the project's toolchain sees.

VS Code users get two ways in. One is the Claude Code extension panel, and the other is typing `claude` in the integrated terminal. The choice does not change where Claude Code executes, because both run inside the container, and both use one `~/.claude` configuration.